Billing, Account and Integration are categories in the taxonomy used by the ticket-triage skill of Anthropic's customer-support plugin. Billing covers payment, subscription, invoice or pricing issues, with signal words including charge, refund, upgrade and downgrade. Account covers account access, permissions, settings or user management, flagged by login, password, SSO or locked out. Integration covers problems connecting to third-party tools or APIs, where typical words are API, webhook, OAuth and sync.